A Java webhook handler at a solar-installation company makes two requests for every new lead: one to open an agent session and another to state the goal, a site-proposal workbook. The developer would like a single request.

Claude Managed Agents (beta) lets the create request carry the outcome, meaning the target and rubric that the session iterates toward. Place a single `user.define_outcome` event in the initial-events parameter, and one call creates the session and starts the work:

```json
{
  "type": "user.define_outcome",
  "description": "Build a site proposal in .xlsx",
  "rubric": { "type": "file", "file_id": "file_01..." }
}
```

The parameter is named `initial_events`, with different spellings in some SDKs. Java and PHP write `initialEvents`, which is the one this handler needs, while C# and Go write `InitialEvents`.